**FAQ: Anthropic organizations and the Verification Portal**

The Verification Portal is where an AWS account, Google Cloud project or Azure subscription gets linked to an Anthropic organization.

*How do I get in?*
Most people sign in at https://portal.anthropic.com. If your Claude Console sign-in goes through AWS or Google Cloud, go to the Console's Grants or Programs page (https://platform.claude.com/settings/grants) and click **Open Verification Portal**. With no Anthropic organization yet, create a free account in the portal and pick **Company or organization**.

*Where does the portal show which organization I'm in?*
Look at the bottom of the sidebar. Clicking the name there lets you select a different organization. Check it before linking, since you can't move a linked account to another organization yourself.

*We have several organizations. Which one links?*
For a program, link from the organization that has the program or is applying for it. To send user profile IDs, link from the organization that creates your user profiles. If you need both and they involve two organizations, your account team tells you which to use.

*What role do I need?*
Admin in the Claude Console, or Owner or Primary Owner on a Claude Team or Claude Enterprise plan. The role is required in every organization that's linked to yours in the portal.

*Is it always safe to switch organizations just to look around?*
No. If you offer Enterprise Frontier Safeguards (EFS) to your customers, hold off on opening the portal from your internal organization or switching to it. Until the internal organization is linked to the one that serves your customers, either action can block that link.